**Troubleshooting: an organization webhook endpoint has gone quiet**

*Applies to organization webhooks (beta) on the Claude API.*

**Symptom.** The URL that you registered for organization events receives nothing, and no notice has arrived.

**Why there was no warning.** Anthropic sends no notification when it disables an endpoint, drops an event, or skips an event for a disabled endpoint.

**Check the state.** This Python SDK code reads an Admin API key from `ANTHROPIC_API_KEY` and prints each endpoint's ID, URL and `state`:

```python
import anthropic

client = anthropic.Anthropic()

for endpoint in client.beta.organization.webhooks.list():
    print(endpoint.id, endpoint.url, endpoint.state)
```

**If the state is `disabled`.** Someone may have turned the endpoint off, or Anthropic may have done so, in which case the `disabled_reason` field says why. There are three automatic triggers to look for:

- The receiver returned a `3xx` redirect.
- The URL resolved to an IP address that is not public.
- Deliveries failed persistently.

**Fix.** Remove the cause, then send an update. The same request works whether you or Anthropic disabled the endpoint:

```http
POST /v1/organizations/webhooks/{webhook_endpoint_id}
anthropic-beta: webhooks-2026-10-07

{"state": "enabled"}
```

Raw HTTP requests to these routes must all carry the `anthropic-beta: webhooks-2026-10-07` header. The SDK and the CLI add it on your behalf, which is why the Python code above does not set it.

**Afterward.** Re-enabling does not replay anything: the events skipped during the disabled period are gone. Catch up by confirming that `state` is `enabled` and then inspecting the resources behind each event group you use. Repeat that check after any endpoint outage, when you first add event types to an endpoint, and on a regular schedule such as once a day.